**Briefing: adding, allocating and assigning numbers in the Zoom Number Management API**

Add, allocate and assign name different operations in the Zoom Number Management API. The Number Management reference in the Zoom plugin, found in Anthropic's `anthropics/knowledge-work-plugins` repository, lists them as follows.

*Adding and allocating.* Both belong to the Phone Numbers tag. BYOC phone numbers are added with POST `/number_management/byoc_numbers`, operation ID `AddBYOCPhoneNumber`. Allocation and unallocation both go through PATCH `/number_management/allocation`, operation ID `AllocateNumber`.

*Assigning to an SMS campaign.* The path is `/number_management/sms_campaigns/{smsCampaignId}/phone_numbers`. A POST (`assignCampaignPhoneNumbers`) assigns a phone number to the campaign, and a DELETE (`unassignCampaignPhoneNumber`) unassigns it. The campaigns can be viewed with two GET operations: `listAccountSMSCampaigns` at `/number_management/sms_campaigns` for the list, and `GetSMSCampaign` at `/number_management/sms_campaigns/{smsCampaignId}` for one campaign.

*Assigning to an SMS consent policy.* The path is `/number_management/sms_consent/{consentId}/phone_numbers`, and it accepts three methods. `AssignPhoneNumbersToConsent` is the POST, `UnassignPhoneNumbersFromConsent` is the DELETE, and `ListConsentPhoneNumbers` is the GET that shows which numbers are assigned to the policy.

*The pattern.* Allocation is done and undone by a single PATCH operation. Assignment is split in two, with POST to assign and DELETE to unassign on the same path.

*Before implementation.* The reference warns that scope names, the OAuth permissions an operation requires, are defined per operation and are frequently granular. The exact scopes for each of these operations should be checked on its Zoom API Hub operation page.